**Q: Where does Claude Code store my "yes" after I approve my organization's settings?**

The approval is recorded in your Claude Code configuration directory. That is `~/.claude`, unless you have set `CLAUDE_CONFIG_DIR`, in which case it goes to the directory that variable selects. What gets recorded depends on the credential used to fetch the server-managed settings (the configuration a Team or Enterprise organization delivers centrally). A saved claude.ai login or the keyless Console sign-in produces one approval per organization. A Claude apps gateway sign-in produces one per gateway, except for a loopback development gateway over plain HTTP, which gets none. Any other credential, such as an API key or `CLAUDE_CODE_OAUTH_TOKEN`, produces one approval kept with the cached copy of the settings.